# Troubleshooting: Claude Code forgets the project between sessions

**Symptoms**

- Each new Claude Code session begins by exploring the codebase again.
- Claude Code has to work out the needed dependencies and the already implemented features every time.
- It makes assumptions about the project and is hard to steer.
- You give the same correction, such as "use server actions instead of API routes", in session after session.

**Likely cause**

The project has no CLAUDE.md file. Without one, Claude Code starts fresh whenever it is opened.

**Fix 1: add a CLAUDE.md to the project root**

CLAUDE.md is a Markdown file that serves as persistent memory about the project. Claude Code reads it automatically at the start of every session, much like an onboarding script for the codebase. Name the stack and the code style in it:

```markdown
# Project

This is a Next.js 15 app using the App Router, Tailwind, and Drizzle ORM.

# Code Style
- Use 2-space indentation
- Prefer named exports
```

With those lines in place, a request to create a React component needs no styling instructions. Claude Code already knows to use Tailwind and to follow the listed conventions.

**Fix 2: save repeated corrections to memory**

When one correction keeps coming back, ask Claude explicitly to save it as a rule in memory, meaning CLAUDE.md. In the case above, you would tell Claude to always use server actions instead of API routes and ask it to save that rule. The next time you open the project, Claude will know it.